The Cargo feature `admin` brings the Admin API into the Anthropic Rust SDK. A Cargo feature is an optional piece of a Rust crate that a project turns on by name, and the `anthropic` crate keeps its Admin API support behind this one. Enable it from the project directory:

```bash
cargo add anthropic --features admin
```

Since the SDK is in beta, a minor release before version 1.0 can include breaking changes.